A terminal coding agent on the Claude API fills a system prompt template before every request, inserting the current time, working directory, and tool version. The model's earlier reasoning stops carrying over between turns.

The cause is the preserved-thinking prefix check: a replayed `thinking` block verifies only if the conversation before it, system prompt included, is unchanged. This break is reported as `system_rerendered` with kind `system_changed`. Account lines, memory or instruction files, and flags trigger it too.

The fix makes the history append-only:

1. Render the system prompt once, store its bytes with the conversation, and replay them.
2. Put per-session facts, such as the starting directory, in the first turn.
3. Send later changes as appended `role: "system"` messages.

The third step needs a model that accepts mid-conversation system messages; Claude Sonnet 5, for example, does not.